**Where does my instruction go when I attach an MCP resource?**

*Hey! I read a document from my Model Context Protocol (MCP) server and want Claude to summarize it. Do the document and my request need separate messages? Anthropic TypeScript SDK.*

One user message holds both. Make its `content` an array containing the converted resource and a text block:

```typescript
import { mcpResourceToContent } from "@anthropic-ai/sdk/helpers/beta/mcp";

const resource = await mcpClient.readResource({ uri: "file:///path/to/doc.txt" });
await anthropic.beta.messages.create({
  model: "claude-opus-5-6",
  max_tokens: 1024,
  messages: [
    {
      role: "user",
      content: [
        mcpResourceToContent(resource),
        { type: "text", text: "Summarize this document" }
      ]
    }
  ]
});
```

`mcpClient` is your connected MCP client. The beta helper `mcpResourceToContent()` throws `UnsupportedMCPValueError` when the Claude API doesn't support the value, for example an unsupported MIME type.